**Q: Before I put a Principal Access Boundary on Claude Tag's Google Cloud identity, what are the gotchas?**

Check two limits. The first is coverage: Google Cloud blocks only the permissions it lists for the policy's enforcement version. A permission missing from that list can still be used by the identity outside your organization, so the boundary isn't a complete seal.

The second is public resources. Under the policy, the identity loses access to Google-owned public resources such as BigQuery public datasets. If Claude needs them, make the identity eligible for resources in the Google-owned organization.

The policy, which lists your organization, folders, or projects to limit where Claude Tag's identity can reach, is optional.